**Can a hook tell whether an expanded prompt came from a slash command or from an MCP prompt, and with which arguments?**

Yes, through the `UserPromptExpansion` event in the TypeScript Agent SDK. Its input, `UserPromptExpansionHookInput`, has an `expansion_type` field with two possible values: `"slash_command"` and `"mcp_prompt"` (MCP being the Model Context Protocol). The command's name is in `command_name` and its arguments are in `command_args`, which is a single string rather than an array. You also get the `prompt` string, and `command_source` is the only optional field that this type adds.

```typescript
type UserPromptExpansionHookInput = BaseHookInput & {
  hook_event_name: "UserPromptExpansion";
  expansion_type: "slash_command" | "mcp_prompt";
  command_name: string;
  command_args: string;
  command_source?: string;
  prompt: string;
};
```